Over a two-hour session, a travel-planning agent collects dozens of flight and hotel search results. The early ones are stale, and the developer wants them out of the context. Her first idea is a loop that blanks old search outputs in the message list before each call to the Claude API.

With preserved thinking, that loop costs her the model's earlier reasoning. The API checks that the history ahead of each replayed `thinking` block is unchanged, and blanking a `tool_result` that was already sent counts as an edit.

Server-side context editing is the feature that fits. It does the later clearing of old tool results on the server, so her client keeps replaying the history as it was sent. She uses `clear_tool_uses_20250919`, which is available under the beta `context-management-2025-06-27`, and deletes her client-side trimming loop.